An exchange student in Seoul switched the Claude app's menus from English to Korean and is puzzled that Claude still speaks English aloud. The explanation lies in how Claude's voice mode handles language. Until a voice language has been chosen, voice mode may start in the device's language. Once one has been chosen, as the student did earlier with English, changing the app's display language doesn't alter it. The quick remedy is to ask Claude, during the voice conversation, to switch to Korean, which is in beta like every language other than English. The student has a second need as well: talking face to face with a landlord who speaks only Korean. For an in-person conversation with someone who speaks another language, the feature to use is Claude's live translation on the phone.